Someone who has to create an Xsolla Publisher Account, or who needs API keys for Xsolla, is covered by a dedicated guide inside the Xsolla AI Toolkit plugin in the Claude marketplace. That guide deals with opening a new Xsolla merchant account and getting API credentials for it. Among the plugin's eight skills, the one that does this job is called merchant-setup.